`web_fetch` in a Claude Managed Agents (beta) session accepts URLs from five sources:

1. User message text, including end-user text you relay
2. The description of a `user.define_outcome` event
3. The address of a web search result
4. A page `web_fetch` returned earlier, if it is not a PDF and shows the full URL
5. The result of a custom tool Claude called directly, unless marked `is_error: true`

A URL written without `https://`, such as `example.com/docs`, can count. A link displayed as words, such as "Contact support," cannot always be opened.